**Q: Does `allowedAdminConsoleOrgUUIDs` lock developers to our organization? I figured it blocks every other login.**

Only partly. With this managed setting, Claude Code turns away a sign-in to another organization that's managed in the Enterprise Admin Console. It does not reject claude.ai logins, Claude Console logins, or API keys. That has a consequence: while a developer isn't signed in to your organization, logging in to a Team or Enterprise organization, or using a login or API key from a Claude Console organization, can bring in that organization's server-managed settings. From Claude Code 2.1.337, those settings are limited if the organization isn't in your list; earlier versions apply them without those limits.